**Planning table columns before the first call**

Lena builds internal admin tools for a publisher. She is designing a table to store a record of each access set that Claude uses in Slack and needs to know which fields to expect.

Each set is a Claude Tag Bundle, a named set of access for a Slack channel or workspace. Get Bundle (`GET /v1/organizations/claude_tag/bundles/{bundle_id}`) in the Claude API's beta organization API returns a `BetaClaudeTagBundle` object. An example 200 response with placeholder values looks like this:

```json
{
  "id": "id",
  "created_at": "2019-12-27T18:11:19.117Z",
  "description": "description",
  "display_name": "display_name",
  "instructions": "instructions",
  "type": "bundle",
  "updated_at": "2019-12-27T18:11:19.117Z"
}
```

That gives Lena seven fields: `id`, `created_at`, `description`, `display_name`, `instructions`, `type`, and `updated_at`. The `type` value is `"bundle"`, and the two timestamps are strings such as `"2019-12-27T18:11:19.117Z"`. The Bundle's Plugins, repositories, credentials, and domains are not returned here, so she fills those tables from their own endpoints.